Some developers would rather spend their time on their tools than on the code around them. With Claude API tool use, that surrounding code includes the agentic loop (sending tool results back to Claude and handling its next tool requests), the wrapping of errors, and type safety. The SDK provides an abstraction that manages all three automatically, and it is called the tool runner.